**Q: New to Skills here, and the notebooks are a lot to take in. Does the Claude Skills Cookbook link to any help articles, maybe one on making a skill just by chatting with Claude?**

It links to two. The README of the Claude Skills Cookbook, in Anthropic's `anthropics/claude-cookbooks` GitHub repository, lists both Claude support articles among its resources, and both are hosted on support.claude.com. The one matching your question is "How to create a skill with Claude through conversation," described as an interactive skill creation guide. The other, "Teach Claude your way of working using Skills," is a user guide for working with Skills. Skills are packages of instructions, executable code and resources that Claude can discover and load dynamically for specific tasks.